Before a Claude artifact running as a desktop app can send notifications, react to key combinations while the user is in other apps, draw over other windows and read where the cursor is, show a macOS menu bar item or Windows tray icon, or run programs and change files, it has to request that ability. Each request offers "Allow" and "Don't allow," and it carries a warning when Claude can't tell who made the app or the app comes from outside the user's organization. These are the five permissions of the beta Install as app feature, the broadest being Full access to this computer.